**Checkpointing versus expiry of code execution containers**

Checkpointing happens to a Claude API code execution container after about 5 minutes of inactivity, and it is reversible: a request carrying the container's ID restores it. Expiry comes 30 days after the container was created, and restoring works only inside that window. The response's `container` object has an `expires_at` timestamp, but it is a shorter rolling value that doesn't report the 30-day limit.